**Decision guide: should `auto_stop` stay on in your self-hosted polling loop?**

This guide applies to Claude Managed Agents, which is in beta, when you serve a `self_hosted` environment with the SDK work poller (`work.poller()` in Python, `new WorkPoller()` in TypeScript, `environments.NewWorkPoller()` in Go). The poller claims work items from the environment's queue and gives each one to your loop body.

The option in question is `auto_stop` (TypeScript `autoStop`, Go `AutoStop`). While it is on, the poller posts a stop signal for a work item as soon as your loop body finishes with it. It is on by default: `true`, or `True` in Python. The question to ask is which component posts the stop.

**Does the loop body call `handle_item()`?** This `EnvironmentWorker` method (TypeScript `handleItem()`, Go `HandleItem()`) handles one already-claimed work item and posts the stop on its own. Turn `auto_stop` off.

**Does the loop body launch a sandbox and move to the next item?** Here the loop body ends before the session's work does. Turn `auto_stop` off, and make sure that the worker inside the sandbox posts the stop when the session's work ends. Both `ant beta:worker run` and `handle_item()` do that.

**Neither of these?** Those are the two cases that call for the change. Otherwise the default applies and the poller posts the stop.

| SDK | Option | Value that turns it off |
| --- | --- | --- |
| Python | `auto_stop` | `False` |
| TypeScript | `autoStop` | `false` |
| Go | `AutoStop` | `param.NewOpt(false)` |

Go developers should note that the value is wrapped in `param.NewOpt`.